**Claude Tag read-only mode**

Claude Tag read-only mode stops most manual changes to the settings of Claude Tag, which is Claude working as a teammate in Slack. It matters to Claude Enterprise organizations that manage those settings with the beta Claude Tag API, because the later change to a setting wins whether it arrives from the API, claude.ai, or Slack. The mode's coverage is most manual changes, not every one of them.